**Sequence of a launch review: from context to calibrated finding**

This timeline follows three stages of the launch-review skill in the product-legal plugin of Anthropic's claude-for-legal repository.

**Stage one: settle the context.** Claude is told to check `## Matter workspaces` in the practice-level CLAUDE.md. For in-house users the default is `✗`, so the review relies on practice-level context and the matter machinery stays invisible. If workspaces are enabled and no matter is active, Claude asks which one applies, and the user either runs `/product-legal:matter-workspace switch <slug>` or answers `practice-level`. The active matter's `matter.md` supplies matter-specific context and overrides, and outputs go to `~/.claude/plugins/config/claude-for-legal/product-legal/matters/<matter-slug>/`. Files from other matters may be read only when `Cross-matter context` is `on`.

**Stage two: collect the material.** Five inputs are gathered: the PRD (product requirements document), a separate spec or design doc if there is one, any marketing plan, the launch date and the launch tracker ticket. Urgency is calibrated from the launch date. A connected Jira or Linear MCP lets the skill pull the ticket history, which matters because earlier comments often hold context that the PRD leaves out.

**Stage three: calibrate.** Each finding is compared with the team's risk calibration table, which the skill calls the difference between itself and a generic checklist. Claude is told to match how the team actually works. Where the table says new data collection leads to a PIA (privacy impact assessment) and ships in 1-2 days, the review should reflect that, and should not warn that a full DPIA (data protection impact assessment) and regulatory consultation might be required.